**Tightening a policy breaks a gardening advice bot**

A plant nursery's advice bot ran well on Claude Platform on AWS with the `AnthropicLimitedAccess` AWS managed policy. The developer swapped it for a hand-written policy listing only the `aws-external-anthropic` actions the bot uses, and requests began failing with a 403 `permission_error`.

The managed policy had been supplying two more permissions. Every caller needs `sts:GetWebIdentityToken` and `sts:TagGetWebIdentityToken`, because the gateway calls AWS STS as that principal to obtain a token for Anthropic. A principal already has both if it holds administrator access or one of these managed policies:

- `AnthropicFullAccess`
- `AnthropicLimitedAccess`
- `AnthropicReadOnlyAccess`

A custom IAM policy must grant both actions itself. The developer can reattach the managed policy, or keep the custom one and add Allow statements for the two STS actions on `"Resource": "*"`.